**Worked example: who approves, who pays and whose settings apply under linked billing**

Linked billing (beta) on the Claude Platform lets a third-party platform's end customers pay for Claude API usage without sharing an API key. This example follows a hypothetical workflow automation tool and one customer, a large engineering team that already has Anthropic billing.

*Approval.* The team links once for its whole organization. The link must be approved by a Console user with an Owner, Admin or Billing role. A solo developer would go through the same process, and if the team later adopts a coding agent that also supports linked billing, it approves that platform as well.

*Billing.* The team keeps its existing Anthropic billing and sets its own spend limit for the tool.

*Request A.* The tool runs a workflow and decides that the customer pays for this request. The Claude API cost passes to the team.

*Request B.* The tool runs a feature that it has chosen to cover itself, so the platform pays. Both outcomes are possible because the platform decides the payer on each request, and it can cover some features by product or instance.

*Settings.* Suppose the team has an IP allowlist in its own organization. Request A is billed to the team, yet it runs in the platform's organization, as all linked billing requests do. The team's allowlist does not apply to it, and neither do other settings in the team's organization, such as encryption keys and data retention.